Refresh tokens belong in one of a Claude connector's sign-in paths and not in the other. The interactive OAuth flow depends on them, so an authorization server continues to issue them there. When Claude instead presents a signed identity assertion, the server validates it, finds the matching user and answers with a standard OAuth token response that has `expires_in` and no refresh token. That second path is the JWT bearer grant of Enterprise Managed Auth, offered on Claude Team and Enterprise plans.